Before a monthly review, a commercial director wants one view of how sales did in the period, with the latest inquiry and its quote linked in. Her IT contact asks whether producing it will change anything in the company's business systems.

The rfq-to-quote skill in Claude for Manufacturing produces a Sales command-center page alongside its other documents. The page shows commercial performance for the period and carries the intake record and the quote by reference. It is an artifact that is placed, and nothing is written to a system, so the IT contact's answer is no. The skill points to the plugin's `shared/command-center.md` for how the page works and why it is never a write.